The `plugins` field of a Claude Code `settings` marketplace source is an inline plugin catalog with no hosted file behind it. Each item in it takes `name`, `source`, `description`, `version`, `strict`, `engines`, `headers`, and `headersHelper`. An item's `source`, which says where Claude Code fetches that plugin from, needs to be written as an object type. A relative path won't do, since no repository exists for it to resolve against.